**Q: Do the Claude for Manufacturing skills hand work to each other, or does each run alone?**

The plugin links its skills into five chains, each a sequence of steps:

- **RFQ to quote:** customer-inquiry-intake → data-consolidate → design step in Fusion → quote-build, with four gates
- **Inspection to CAPA:** ncr-writeup → root-cause-capa
- **Morning plant pulse (scheduled):** data-consolidate → daily-production-report
- **Breakdown to next report:** breakdown-diagnosis → daily-production-report
- **Supplier escape to alternate source:** ncr-writeup → root-cause-capa → supplier-quote-request

Here an RFQ is a request for quote, an NCR is a nonconformance report, CAPA means corrective and preventive action, and Fusion is Autodesk Fusion. Some skills appear in two chains: `data-consolidate`, `daily-production-report`, `ncr-writeup` and `root-cause-capa`.